An elevator maintenance company's dispatcher only wants to view open jobs through Claude, but the setup screen makes it easy to grant everything at once. Anthropic's Small Business plugin addresses this in its build-connector skill, which tells Claude to request only the narrow access the job needs. Asking for full access because it is simpler than working out the minimum is the failure it names. Its reasoning is that a connector with write access to the system of record can do damage the owner has no way to reverse or even notice. The scope is to be stated in plain terms before anything is created, as in this example:

```
Read-only is enough for this — it only needs to see work orders. If you later
want it creating them, that's a separate change and I'd add approval gates.
```